**Six connections per host, and how the MCP Inspector works within them**

Browsers cap HTTP/1.1 connections at six per host, and that pool belongs to the whole origin, so every open tab shares it. To fit inside the cap, the MCP Inspector web client holds one connection per tab. However many sessions (server connections kept open by the backend) a tab starts, their traffic travels over that tab's one open event stream to the backend. A tab with several sessions therefore still holds only one stream.